**Setting model quality aside, what has GitLab said about Anthropic as a partner?**

Taylor McCaslin, GitLab's Group Manager of Product, Data Science AI/ML, pointed to shared values and an easy working relationship. In Anthropic's customer story on GitLab, McCaslin said: "Anthropic shares our values of privacy and transparency and are straightforward to work with. That's especially important for us as an enterprise organization that builds reliable software." The story adds that this reliability is essential to GitLab as it works to deliver stable, secure software development tools to its customers.